**Q: My understanding is that everything in a Claude Enterprise plugin has to be launched by the user with a slash. True?**

That describes commands only. A command is a saved prompt, and a member runs it by typing `/` followed by the command's name. Skills and hooks start differently. A skill consists of instructions and files, and Claude loads it when a task calls for it. A hook is an action tied to an event in a session, such as the moment before Claude uses a tool, and it runs automatically when that event occurs. So the trigger is the member for a command, the task for a skill and the session event for a hook. One plugin can contain all three together.